Dustin Hillard, CPTO of the managed detection and response provider eSentire, drew a line between benchmarks and production in Anthropic's case study on the company. Benchmarks, he said, measure whether a model can solve a known problem in a controlled environment. eSentire needed Claude "to solve unknown problems in live customer environments, thousands of times a day, with expert-level depth on every single one," and he said Opus 4.6 is meeting that challenge. Hillard added that before agentic investigations the company had to choose between depth and speed.